**Q: Can we connect the Claude Office add-in to Azure AI Foundry without handing the resource key out?**

Yes. The `claude-for-msft-365-install` plugin's setup wizard offers a keyless alternative in which each user authenticates with their own Entra identity. Instead of the API key, you capture these values:

- `azure_resource_name`
- `entra_sso=1`
- `graph_client_id`, which identifies your organization's own Entra app
- `entra_scope=https://cognitiveservices.azure.com/.default`
- `gateway_auth_source=entra`

Two things must be in place on the Azure side. Your Entra app needs the Azure Cognitive Services `user_impersonation` permission, and each user needs the **Cognitive Services User** role on the Foundry resource. This path also always needs admin consent on the Cognitive Services permission.